**One, three, seven and twenty-one days**

Review gaps after a correct answer grow from +1 day to +3, +7 and +21 days, attached respectively to the new, learning, review and mastered buckets. A card climbs that ladder one step at a time, advancing a single bucket each time the student rates the answer `right`. The four levels form a simple Leitner-style system, in which better-known cards return less often. It is the scheduling scheme used by the flashcards skill in Anthropic's claude-for-legal law-student plugin.